The `/analyze-bond-basis` command in the LSEG Financial Analytics Plugin runs a workflow of seven steps:

1. Gather input.
2. Price the bond future.
3. Price the cheapest-to-deliver (CTD) bond.
4. Compute the implied repo rate.
5. Track the historical basis.
6. Add sovereign credit context.
7. Synthesize the report.

The plugin is partner-built and sits in Anthropic's anthropics/financial-services repository on GitHub.